AWS credentials authenticate the example curl request that deletes a Managed Agents session on Amazon Bedrock. The access key ID and secret access key go in `--user "$AWS_ACCESS_KEY_ID:$AWS_SECRET_ACCESS_KEY"`, and the AWS session token goes in the header `x-amz-security-token: $AWS_SESSION_TOKEN`. The option `--aws-sigv4 "aws:amz:$AWS_REGION:bedrock"` selects the scheme. That scheme is AWS SigV4, as used in the example for the Claude API's beta Delete Session (Amazon Bedrock) endpoint.